Listen Labs is a plugin listed in the Claude marketplace under the tagline "Analyze user insights from Listen Labs." It connects Claude to a user's Listen Labs studies and supports four activities directly from Claude: browsing those studies, pulling response data, reviewing study designs, and surfacing analysis insights. The listing page carries an "Add to Claude" link.